After updating a vault credential through the Claude API, a caller gets the credential back without its secrets, since responses never include sensitive fields. The reply to `POST /v1/vaults/{vault_id}/credentials/{credential_id}` can't be used to read back a stored token. For a static bearer credential, for example, the returned `auth` shows `type` and `mcp_server_url`, next to fields such as `id`, `vault_id`, `display_name`, `metadata` and `updated_at`. The beta Update a Credential endpoint names this return type `BetaManagedAgentsCredential`.